**Q: What value formats do the plugin analytics filters expect for names, users and groups? And if someone left a group at noon, are they still matched?**

For `filter[]` on the Claude API's `GET /v1/organizations/analytics/plugins`:

- `plugin_name` matches case-insensitively.
- `user_id` takes a tagged user id (`user_...`), as emitted in responses.
- `rbac_group_id` takes either the tagged id (`rbac_group_...`, as emitted in responses and by the spend-limits API) or a bare group UUID.

The person who left at noon still matches for that day. The group filter uses time-of-usage attribution: it matches users who held the group at any point during each covered UTC day, rather than going by current membership.